**Q: New to Foundry here. A teammate says Claude Fable models work with the SDK's browser and desktop toolsets on Microsoft Foundry, but ours is hosted on Azure. Does the hosting change anything?**

It does. Your teammate's claim holds for Microsoft Foundry (hosted on Anthropic), which has the wider list. Microsoft Foundry (hosted on Azure) supports seven models for the browser and computer use toolsets in the Python and TypeScript SDKs, in beta through the Messages API:

- Claude Opus 5.5, Opus 5, Opus 4.8
- Claude Sonnet 5.6, Sonnet 5.5, Sonnet 5
- Claude Haiku 5.5

Missing from the Azure-hosted list are all Claude Fable models, all Claude Mythos models, and Claude Opus 5.6. The Anthropic-hosted variant includes those, for 14 models in total.